An issuer URL shaped like `https://identity.anthropic.com/issuers/<issuer-id>` tells a connector's authorization server that Claude, not the customer's identity provider, signed the identity assertion. The URL belongs to one customer's Claude organization, and every organization has a different `<issuer-id>`. That value should not be mistaken for the organization's ID, because the two aren't the same. Enterprise Managed Auth, a Team and Enterprise plan feature, calls such assertions Claude-issued.